Seeing a deprecation warning after turning logging off isn't a misconfiguration in the Anthropic TypeScript SDK. Such warnings can show up whichever log level is active, `'off'` among them. Supplying your own logger won't redirect the ones that concern a deprecated model or `thinking` setting. For those warnings, the SDK calls `console.warn` regardless of any custom logger.